**Message flow with images in the Claude API**

The message flow for images in the Claude API works just like a text-only interaction. The developer's server sends Claude a user message that contains both image blocks, which hold the pictures, and text blocks, which hold the question or instructions. Claude responds with a text block containing its analysis of what was sent.